**How do I make sure the model consults the advisor?**

*With other tools I force a call through `tool_choice`. I expected to do the same for the Claude API advisor tool on `claude-opus-5-6`. Is that supported?*

Not on that model. In the advisor tool (beta), the executor is the request's top-level `model`, which consults a separate advisor model for guidance. These executors reject forced `tool_choice`:

- `claude-fable-5-2` and `claude-mythos-5-2`
- `claude-fable-5-1` and `claude-mythos-5-1`
- `claude-opus-5-6` and `claude-opus-5-5`
- `claude-sonnet-5-6` and `claude-sonnet-5-5`

On any of the eight, leave forcing out of the request and nudge the call from the prompt. For example, write an instruction such as "Consult the advisor to plan your approach before you start the refactor."